To remove a Slack channel where Claude is on through the Claude Tag API, first set `enabled` to false on that channel and then send the removal. Claude counts as on whether the channel's own setting or an inherited one turns it on. Skipping the first step yields status `400` with the code `slack_channel_enabled`, except for organizations under a restricted compliance configuration, which can remove such a channel directly. The API is a beta for Claude Enterprise organizations only.